**Q: I run a small shop and I'm new to Anthropic's Small Business plugin. I'm guessing I have to literally ask for a "report" before the report-builder skill gets used?**

A: No. The report-builder skill's description says to reach for it even when the owner names the metrics without using the word "report." A request like "can you track this every week" qualifies, as do "I need to see these numbers monthly" and "put together a KPI dashboard."

The skill is meant for small business owners asking for a report, a dashboard, a KPI (key performance indicator) pack, a metrics summary, or recurring numbers. The examples it gives include "sales by location versus last year," AR (accounts receivable) aging, and labor as a percentage of revenue.